**Sessions that lost their instructions after an upgrade**

Rafael's launch script keeps only the options it recognizes before starting Claude Code. After an upgrade, sessions at his robotics company seem to be missing their usual instructions, and the prompt text he used to see among the arguments is gone.

He runs a Claude Code self-hosted environment (public beta on Team and Enterprise plans). Before v2.1.281, the runner gave wrapper scripts the prompts from Anthropic's control plane inline, as `--system-prompt <text>` and `--append-system-prompt <text>`. Runners on v2.1.281 or later write each prompt to a file in `CLAUDE_CONFIG_DIR`, the session's config directory, and pass `--system-prompt-file <path>` or `--append-system-prompt-file <path>`. Rafael's filter discards these flags, and a session that loses one runs without the instructions the control plane sent.

A wrapper or `command` hook must neither drop nor rewrite them. This line forwards them with every other argument:

```bash
exec "$CLAUDE_RUNNER_CLAUDE_BIN" "$@"
```